**Decision Guide: Which Claude Surface Fits the Task?**

The Claude product matrix in Anthropic's Claude Cowork product guide sorts work among Chat, Claude Code and Claude Cowork. Three questions follow from it.

**Is the task a conversation about drafting, research or analysis?**
Chat fits this case. The matrix describes it as best for conversational drafting, research and analysis in a chat interface, and lists its users as anyone. Chat runs in the browser, on desktop and on mobile. A representative request is "Summarize this report and draft a response."

**Is the task coding inside a repository?**
Claude Code fits here. Its strength, according to the matrix, is agentic coding inside a repo, which covers building, refactoring and testing. Developers are the primary users, and it runs in the terminal and the IDE. The matrix illustrates it with "Refactor this module and run the tests."

**Does the task touch files and several tools?**
Claude Cowork is the match for cross-app knowledge work that touches files and multiple tools. It runs in the Claude desktop app. Its primary users are knowledge workers, with analysts, PMs, operators, researchers, marketers and lawyers named as examples.

The location of the material helps to answer the third question. The guide describes Cowork as "the place where work gets done" and says it meets work where it already lives. That means local files and folders, connected cloud apps like Slack and Google Drive, and the browser via Claude in Chrome.